**How to get from no access to a running session on your own Managed Agents server**

This sequence outlines the work for self-hosted Claude Managed Agents, the option in which you host the Managed Agents service and its sandboxes.

1. **Obtain access.** Ask your Anthropic account team. If you are a member of a Claude Console organization that has access already, sign in to the Claude Console and switch to that organization. Prior use of the Anthropic-hosted service is not required.
2. **Give the server a database.** Use PostgreSQL 16 or later. A server with no database keeps agents, sessions, and session history in memory, and restarting it erases them.
3. **Create an environment and its environment key.** The admin CLI, `cma-server-admin`, does both. Run it on Linux (x86-64 or Arm) or on macOS with Apple silicon.
4. **Arrange workers.** A worker is the program that takes work from the server and runs the agent's shell and file tools. It is either an `ant beta:worker` command or an SDK worker.
5. **Run a session.** Your code and scripts reach the server with the SDK or the `ant` CLI. People can open the console, a webpage at the server's address, and sign in through your identity provider to create agents and run sessions.

**Warning for step 4.** The agent's `bash` tool is a real shell. It has the permissions and the network access of the worker process, and the worker does not isolate it. Any worker that you launch yourself belongs in a disposable container or VM that holds nothing you need to protect.